**Why isn't Claude Tag using Notion in my ongoing thread?**

*We added the Notion connector to Claude Tag an hour ago. In a fresh thread it works great, but in the long thread we've had going since morning Claude ignores Notion. Did something break?*

That difference is expected. New threads pick up the Notion connector on their own, but in an existing thread you need to ask Claude to use the service by name. In your long thread, write something like "@Claude use Notion to find the launch plan." The alternative is to start a new thread in a channel where the connector is on.